`spawn_depth` is an optional number on `SDKTaskStartedMessage` in the TypeScript Agent SDK that shows how deeply a subagent is nested. Claude Code sets it only on `"local_agent"` tasks, which are subagents. Depth `1` means the main thread spawned the subagent, depth `2` means a depth `1` subagent spawned it, and the count continues that way. The field requires Agent SDK v0.3.238 or later.

```typescript
if (message.type === "system" && message.subtype === "task_started") {
  if (message.task_type === "local_agent") {
    console.log(message.description, message.spawn_depth);
  }
}
```